**Finding a stdio MCP server's own diagnostic output in the Inspector**

A stdio server can be launched through the MCP Inspector web client like this:

```bash
npx @modelcontextprotocol/inspector node build/index.js
```

The diagnostics that such a server prints about itself usually go to its process's `stderr` stream, the convention that most stdio servers follow. To read that stream while connected, open the tab called Console, which shows it for the connected stdio process.